**What happens when a Claude Code login lapses with no fallback credential**

Suppose a developer's only credential in Claude Code is a claude.ai login, and that login passes its expiry and can no longer be refreshed. Model requests then stop succeeding. Signing in again with `/login` restores access, and moving to Claude Console billing is the alternative route. Before either step is taken, each failed request reports one of two messages: `Login reached its time limit` or `Login expired`.